**Learning Claude Before and After Claude Academy: A Comparison**

The general availability of Claude Academy changed where learning material for Claude is found. The table sets the earlier arrangement beside the present one.

| | Before Claude Academy | With Claude Academy |
|---|---|---|
| Courses | Ran on a separate course site | At academy.claude.com |
| Other learning material | Spread across claude.com and Anthropic's docs | Tutorials sit alongside courses and completion badges in one place on the web |

Under the earlier arrangement, three locations were involved: the separate course site, claude.com and the docs. Someone taking a course went to the course site, while someone looking for other material searched claude.com or the documentation. Claude Academy puts courses, tutorials and completion badges for Claude and AI at one address, and the Claude changelog gives the purpose as letting people "learn Claude and AI in one place."

One address has been pointed at the new site: visitors to anthropic.com/learn are now redirected to Claude Academy.

Access to the Academy has two levels. The first is open browsing, in which anyone can view the courses and tutorials on the web while signed out. The second is signed-in use, which a learner reaches by selecting Sign in and using a Claude account. Progress tracking and completion badges belong to that second level.